**Do customer-paid requests use the customer's rate limits?**

*I was hoping that once big customers link their Claude organizations, their traffic would stop counting against our rate limits.*

It won't work that way. Linked billing, the beta feature of Claude Platform OAuth that bills Claude API requests to a customer's organization, changes who pays. It doesn't change where the request runs, which is still your organization as the owner of the app.

As a result, these settings of yours govern requests billed to a customer:

* Rate limits
* Usage tier
* Model access
* Service tier
* Data retention
* Encryption keys

Plan capacity and model choices around your own organization's settings, including for the traffic that customers pay for.